**Is there ready-made text about mcpdo that I can drop into CLAUDE.md?**

Yes. The experimental `mcpdo` client from the MCP Inspector package has an `agent-help` command with three forms:

```bash
mcpdo agent-help                  # the guide for coding agents
mcpdo agent-help --skill-path     # path of the installable skill file
mcpdo agent-help --instructions   # block for CLAUDE.md or AGENTS.md
```

The last one is what you want: `--instructions` prints a block meant to be appended to a project's `CLAUDE.md` or `AGENTS.md`. Run the command with no flag to read the guide itself, or use `--skill-path` to find the agent skill file that ships in the package.